**The missing half of a car rental request**

A car rental company has packaged its damage-assessment procedure for Claude, and a developer is drafting the Messages API call to `claude-opus-5-5` that should use it. The draft points at the package but declares no tools, on the reasoning that written guidance has nothing to execute.

That draft is incomplete. The package is an Agent Skill, a directory of instructions and optional resources, and on the Messages API, Skills run in the container of the code execution tool. A request that uses Skills therefore needs two things:

- The code execution tool, included in the request.
- An entry in `container.skills` for each Skill, giving its `type` and its `skill_id`.

A second Skill, such as one for rental contracts, gets its own entry with the same two fields. These steps are specific to the Messages API; Managed Agents attaches Skills differently.